# Cowork questions and answers for Claude Desktop v5.1231.0

These answers cover what Cowork users met in Claude Desktop v5.1231.0, released 2026-11-10.

**Claude edited the session's CLAUDE.md. Why are my global instructions the same as before?**
This version separated the two. Edits that Claude made to a session's CLAUDE.md file stopped updating the global instructions. Settings is the place to change them.

**How can I tell whether a scheduled task ran?**
Look at the task's card. For scheduled tasks that run on your computer, in Cowork and also in Code, the release added statuses: "Needs input", "Didn't run", "Last run failed" and "Last run failed, will try again". The card could also explain a late start with text such as "Waiting for its previous run to finish".

**My organization moved us with an automatic import. Why were my folders already connected?**
On third-party deployments, `claudeAiImport.automatic3pImport` was changed to carry over Cowork projects' descriptions and folders, plus Cowork sessions' folders. The folders were reconnected with no question to you, so Cowork could read and change the files in them as it did before the move. A colleague whose copy was made by an earlier version did not get those items back.

**Why do links open without a confirmation?**
The "Open external link" confirmation was removed for most links to other websites, on third-party deployments too. Some links kept it, such as private IP addresses, names ending in .local or .internal, punycode (xn--) host names, and email or phone links. No setting restores it for the rest.